A user may ask for particular versions of a generative artwork to be highlighted. In that case Claude adds thumbnails of multiple seeds placed side by side, known as "Gallery Mode", along with preset buttons for chosen seeds, each seed being a number that yields one variation. Example button labels are "Variation 1: Seed 42" and "Variation 2: Seed 127". Everything stays in one artifact, following the instructions of the algorithmic-art skill in Anthropic's GitHub repository anthropics/skills.